**Briefing: "Claude Code: Foundations"**

"Claude Code: Foundations" is a webinar from Anthropic that is available on demand. Anthropic's Claude Code specialist team presents it, and it runs for one hour. It is aimed at people who are new to Claude Code, and it takes the form of a hands-on introduction. Live demos appear throughout the session, and they are run against a real service.

The product being introduced is Claude Code, which Anthropic's description of the webinar calls "the agentic coding tool that lives in your terminal and your repo." The terminal and the code repository are therefore the two places where a developer meets the tool.

Within the hour, the team sets out to do three things:

- **Go from a cold install to a fixed bug.** The session starts with Claude Code not yet installed and reaches a bug that has been fixed.
- **Teach Claude the rules of the codebase.** Viewers see how to give Claude the rules of their own project.
- **Scale a single agent into a fleet.** The team shows how groups of developers grow beyond one agent.

The third aim describes a change in how work is organized. A user begins alone, handing Claude Code one-off tasks, and later moves to parallel agent teams. The webinar ties that move to a condition: it happens as a user's needs grow.